# What fills the context window in Claude Code

The context window is the maximum amount of text the model can consider at once. In Claude Code, every turn sends the conversation so far, the project context and the new prompt, so the way material enters a session determines how much room it takes up.

**Pasted text.** Whatever is pasted into a prompt remains in context, complete, until the session ends. Pasting all of `auth.ts` to ask about one function means the whole file is carried on every later message.

**Bare paths.** Naming a file by its path lets Claude open it and read only what matters. A prompt such as "look at the `validateToken` function in `src/auth.ts`" directs attention to one function.

**The @ prefix.** Putting @ in front of a path behaves differently: it injects the entire file, along with its `CLAUDE.md` tree, into context. When the goal is to save tokens, the path should be written without @.

**`CLAUDE.md`.** This project notes file is prepended to every turn. Because of prompt caching, turns after the first are billed at the cache-read rate, which is much cheaper, so the file costs fewer dollars than its line count implies. Caching does not shrink the file, however, and it takes up context-window space on each message. The guideline is to hold it under roughly 200 lines and to remove an old note whenever a new one does not fit.

To see what a session has loaded into context at any moment, run:

```
/context
```